While reviewing a colleague's cleanup script, Dana, a site reliability engineer at a publishing house, notices that its removal call for old key configurations sends no version header. She wonders whether to block the merge.

For the Claude API's Delete External Key endpoint (`DELETE /v1/organizations/external_keys/{external_key_id}`), the `anthropic-version` header is an optional string, so the endpoint does not require it. The documented example requests do include it, with the value `2026-10-21`. If Dana wants the script to match those examples, her colleague adds one line to the curl command:

```bash
-H 'anthropic-version: 2026-10-21'
```

That same header value appears in the examples for the Claude API, for Claude Platform on AWS, and for Google Cloud (Anthropic managed).